Full marking support for a Claude model has three parts: embedded text watermarks on Anthropic's first-party surfaces, text watermarks when the model runs through AWS, Google Cloud, or Microsoft Foundry, and C2PA Content Credentials in files. The models with all three, and without the caveat about non-default temperature, top_p, or top_k that applies to some older models, are Claude Haiku 5.5; Claude Sonnet 5.5 and 5; Claude Opus 5.5, 5, 4.8 and 4.7; Claude Mythos 5.2, 5.1 and 5; and Claude Fable 5.2, 5.1 and 5.